One tenant at one trust level is the scope of a single self-hosted Claude Managed Agents deployment. Consider an environment whose workers can reach a system meant for only some callers. Every caller who has a role in that deployment can start a session there and use the same network and files, and the server API key works there too, as it does everywhere in the deployment. What fails to separate trust levels here is the environment; a separate deployment is what does.